A backend engineer named Aisha has been handed a ticket: make her company's server-side service talk to ThoughtSpot over HTTP. No interface is involved, only requests from one program to another. She uses Claude while coding and wants help aimed at that side of ThoughtSpot.

That help is get-rest-api-reference, one of the components included in the ThoughtSpot Spottercode plugin on the Claude marketplace. The listing describes it as "Guidance for working with the ThoughtSpot REST API v2." The version matters here, since the guidance is stated for v2 of the REST API.

Aisha would add ThoughtSpot Spottercode from its marketplace page with "Add to Claude." The plugin also brings the Spottercode connector, which connects to spottercode.thoughtspot.app, along with separate guidance for general developer documentation and for the Visual Embed SDK.